**Organization ID for Tenant Restrictions**

The Organization ID is the UUID that goes into the `anthropic-allowed-org-ids` header when setting up Tenant Restrictions for Claude. Members of Enterprise plans can find it in two places: under Settings > Account, or at the bottom of the page at Organization settings > Organization and access. Members of Console organizations look in Settings > Organization. Finding this value is the first configuration step.